**My app is pinned to `claude-opus-4-6`. Do I have to move to a 5-series Opus or Sonnet before trying Managed Agents?**

No upgrade is required, because `claude-opus-4-6` is a supported model for Claude Managed Agents (beta). Seven Opus models are supported:

- `claude-opus-5-6`
- `claude-opus-5-5`
- `claude-opus-5`
- `claude-opus-4-8`
- `claude-opus-4-7`
- `claude-opus-4-6`
- `claude-opus-4-5-20251101`

If you would like to try Sonnet, there are four options:

- `claude-sonnet-5-6`
- `claude-sonnet-5-5`
- `claude-sonnet-5`
- `claude-sonnet-4-6`

Watch the spelling of the Opus 4.5 ID, which is the only one in these two families listed with a date suffix. On the Sonnet side, `claude-sonnet-4-6` is the only 4-series entry.